**Q: Someone at a meetup said JetBrains wants to build a "cockpit" for software development. What did they mean, and who is it supposed to help?**

The word comes from JetBrains CTO Vladislav Tankov, in an interview Anthropic published on August 13, 2026. He said JetBrains expects models from LLM (large language model) providers to keep getting more capable, and that what matters now is a kind of cockpit: a space where agents and people collaborate and where people can manage the development process. JetBrains sees an opportunity to build the next generation of products across the agentic software development lifecycle to power it. Tankov forecast that developers will ship more and better code with agents, non-technical roles will play a larger part in creating software, and organisations will get the governance and clarity on return on investment that they need.